**Once my extraction calls finish, how do I know which answer came from which PDF?**

Return the file path along with the text. In the Claude Cookbook's Python recipe "Using Haiku as a sub-agent" (March 13, 2024), the function `extract_info(pdf_path, haiku_prompt)` renders the PDF into base64-encoded PNG pages with the recipe's `pdf_to_base64_pngs` helper, sends those pages and the prompt to Claude Haiku 5.5, and returns a tuple of extracted text and `pdf_path`:

```python
def extract_info(pdf_path, haiku_prompt):
    base64_encoded_pngs = pdf_to_base64_pngs(pdf_path)
    images = [
        {"type": "image", "source": {"type": "base64", "media_type": "image/png", "data": png}}
        for png in base64_encoded_pngs
    ]
    messages = [{"role": "user", "content": [*images, {"type": "text", "text": haiku_prompt}]}]
    response = client.messages.create(model="claude-haiku-5-5", max_tokens=2048, messages=messages)
    return "".join(block.text for block in response.content if block.type == "text"), pdf_path
```

Here `client` is `Anthropic()`. Each result carries its origin as the tuple's second element.